A Model Context Protocol (MCP) client may not know whether a server supports tasks, yet it should get a result either way. The approach is to listen simultaneously for the request's normal response and for `notifications/tasks/created`. If that notification never comes because tasks are unsupported, the normal response settles the matter. If tasks are supported, the notification usually lands first or at about the same time, letting the client start to poll. A synchronous design would have forced waiting for the response before deciding. SEP-1686 (created 2025-10-20, now a historical record) calls this the race pattern.